**`ZOOM_API_KEY` and `ZOOM_API_SECRET` in the Zoom plugin's scribe skill**

`ZOOM_API_KEY` and `ZOOM_API_SECRET` are the two environment variables that the scribe skill of the Zoom plugin marks as required for JWT (JSON Web Token) authentication. The plugin is partner-built and lives in Anthropic's knowledge-work-plugins GitHub repository. `ZOOM_API_KEY` holds the Build-platform issuer key, which goes into the token's `iss` claim. `ZOOM_API_SECRET` holds the Build-platform signing secret, which is used to generate the JWT with `HS256`.

```bash
export ZOOM_API_KEY="your_build_platform_issuer_key"
export ZOOM_API_SECRET="your_build_platform_signing_secret"
```

The quoted strings are stand-ins to be replaced with real credentials.